**Q: My Python agent already uses `AsyncAnthropic` and tools decorated with `@beta_async_tool`. That means I'm using the Claude Messages API's async tools feature, right?**

No, the names overlap but the two things are unrelated. `AsyncAnthropic` and `@beta_async_tool` concern async functions in your Python code. The async tools feature of the Messages API concerns the conversation: your application answers a slow tool call immediately with a `tool_result` block whose `status` is `"running"`, Claude keeps working, and you send another `tool_result` for that call once the outcome is ready. It also requires declaring the wait tool in `tools`. Unless your requests contain running results, writing your tool functions as async doesn't make their calls async in this sense.